The version-drift guide in the Zoom plugin's Electron Meeting SDK skill names four "drift vectors", its term for the kinds of dependency change to which an Electron integration of the Zoom Meeting SDK is sensitive. They are Electron runtime upgrades, Node ABI (application binary interface) changes, native addon compiler toolchain changes, and Meeting SDK wrapper package updates. The guide belongs to the partner-built Zoom plugin for Claude in the GitHub repository anthropics/knowledge-work-plugins.